A contractor takes over a parish newsletter system with two aging jobs. The proofreading job uses an Opus model released before Claude Opus 4.1, and the headline job uses a Sonnet model released before Claude Sonnet 5. Neither has a Claude Opus 5.6 checklist under its own name, so the contractor considers guessing.

Each case has a defined route. An Opus model that predates Claude Opus 4.1 follows the Claude Opus 4.1 changes and checklist, selected under **Migrating from**. For the proofreading job that means, among other changes, always-on thinking and no thinking budgets, sampling parameters or prefill.

The headline job takes two stages. A Sonnet model that predates Claude Sonnet 5 goes through the Claude Sonnet migration guide first. Only after that does the contractor apply the Claude Opus 5.6 changes. Both routes are for Messages API code.